**How can I see my bounding boxes on the page? Research-agent PDF skill, non-fillable form.**

Create a validation image for each page. The PDF skill in the research-agent demo of anthropics/claude-agent-sdk-demos includes a script for this, which you run from the directory containing FORMS.md, once per page:

```
python scripts/create_validation_image.py <page_number> <path_to_fields.json> <input_image_path> <output_image_path>
```

The `fields.json` argument is the file that lists the form fields and their bounding boxes. In the resulting image, red rectangles mark where text should be entered and blue rectangles cover label text, so you can compare the coordinates you recorded with the actual layout of the form.